# A Grades 3–5 Science Lesson, Phase by Phase

The `k12-lesson-plan-creation` skill in Anthropic's k12-teacher-skills repository loads a science reference that lays out a grades 3–5 lesson in six timed phases. It uses three abbreviations: SEP (science and engineering practice), CCC (crosscutting concept) and DCI (disciplinary core idea).

1. **Launch Phenomenon, 5–10 min.** The teacher presents a specific, puzzling observable event and withholds the explanation. Students are asked, "What do you notice? What do you wonder? What questions do we need to answer to explain this?" The driving question is posted, and earlier work is brought in: "Last time we figured out ___. Does that help us here?"
2. **Investigation, 15–20 min.** Evidence comes from a lab, a data analysis or a scientific text analysis. Students have a clear SEP role (planning an investigation, analyzing data, or constructing an explanation from a text) and record data in a structured format. The plan names three or more look-fors with specific student behaviors and teacher moves.
3. **Sensemaking Discussion, 10–15 min.** Think-Write-Pair-Share leads into whole-class talk. The teacher orders responses from simple observations toward mechanistic explanations and presses toward the CCC: "What pattern do you notice in your data? What does that tell us about cause and effect here?"
4. **Claim-Evidence-Reasoning Writing, 10 min.** Students write a structured response in that format.
5. **Model Update, 5 min.** Students add to or revise their model.
6. **Exit Ticket, 3–5 min.** A new small phenomenon, different from the one investigated, is explained using the day's CCC/DCI. Responses are sorted as *Got it*, *Almost there* or *Needs re-teaching*.